An analytics engineer reviewing the Fullstory connector for her team asks a practical question: which tools let Claude create analyses, and which run them?

The Fullstory connector exposes tools with a `build_` prefix and tools with a `compute_` prefix:

```
build_dashboard
build_funnel
build_journey
build_metric
build_multi_metric
build_segment
compute_dashboard
compute_funnel
compute_journey
compute_metric
```

There are six build tools and four compute tools. Dashboards, funnels, journeys and metrics appear in both groups, while `build_multi_metric` and `build_segment` have no compute tool of the same name. They match two capabilities that Fullstory's listing describes: building segments, metrics and funnels from a user's own words, and computing counts, rates, trends, funnels, journeys and dashboards on demand.